Form contents reach the OAuth client if your connector's authorization server answers the allow button with a 307 redirect, so use 302 or 303 for any redirect at that point. Two more safeguards apply to the same page when people sign up with Claude, a Beta Service: no framing by other sites, and an allow button submitted by `POST` with a session-tied token for cross-site request forgery (CSRF) protection. The page that all three protect is your permission screen, where the person grants the client access.